Remote MCP, the connector in Remote's Claude marketplace listing, links AI tools to Remote's global employment infrastructure. The listing gives five uses for it: querying workforce data in natural language, building compliance dashboards, planning reorgs (reorganizations), auditing contracts, and automating HR workflows. These uses are Remote's listing's own account of what the connector can be used for.